**Starting and finishing a maintenance loop unattended**

No person has to launch a Stage 6 monitoring run in Claude Academy's AI-native SDLC playbook, since Claude keeps no state between runs and needs no interaction during one. Two hosting shapes fit: an Agent SDK service inside a sandboxed container, or a non-interactive step on a CI runner. What fires the run may be an in-network cron job, a webhook sent by the monitoring stack already in use, or a scheduled GitHub or GitLab workflow. The playbook calls this firing mechanism the trigger layer.